# Support chat: a PHP developer cannot find the worker class

**Developer:** Our backend is PHP. I created a `self_hosted` environment in Claude Managed Agents so that tools run in our container. Where is `EnvironmentWorker` in the PHP SDK?

**Support:** It isn't there. The worker helpers, meaning `EnvironmentWorker` and the poller that claims work items, ship only in the Python, TypeScript and Go SDKs. Java, Ruby, PHP, C# and Rust don't have them. Write the worker in one of the three supported languages or run the `ant` CLI. Are you on Claude Models on Google Cloud (Anthropic managed)? Neither route works on that platform.

**Developer:** We aren't. I'll take the CLI. The agent also needs a memory store.

**Support:** That changes the answer. The `ant` CLI worker gives you a fixed set of built-in tools, but it won't mount `memory_store` resources, and PHP has no support for them in self-hosted sandboxes, nor do C#, Java, Ruby or Rust. You need `EnvironmentWorker` in Python, TypeScript or Go. Also check that you aren't on Claude Platform on AWS, where self-hosted sessions with a store are rejected at session create.

**Developer:** Fine, TypeScript. I'm building a deployment in the Console and the form shows no memory option.

**Support:** The Console deployment form leaves memory stores out when the target environment is self-hosted. Attach the store through the API or an SDK.

**Developer:** Can I add our GitHub repository as a resource in that same call?

**Support:** No. Sessions and deployments on a self-hosted environment take `memory_store` and nothing else. A `github_repository` or `file` resource returns a 400 reading "Environment env_... is a self-hosted environment. `resources` are not supported with self-hosted environments."